**S&P Global connector in Claude**

The S&P Global connector lets Claude pull a borrower's filings, several years of financials and peer spreads into a conversation. It has to be enabled before Claude can use it. In Claude, the connector is listed as "S&P - Deterministic Retrieval", so that is the name to look for when turning it on. A credit analyst working in Claude Cowork might use it with a request such as "Pull three years of financials and peer spreads from S&P Global."